Priya builds a tutoring app and keeps both organization resources and Managed Agents resources in one Terraform configuration for the Claude API. She has just signed in as an organization admin with `ant auth login --profile admin --scope org:admin`, and she wonders which login her agent resources will now use.

With the Anthropic Terraform provider, any resource that has no `provider` line goes through the default block, the one without an alias. At a terminal, that block uses whichever profile is active. Each `ant auth login` makes its own profile the active one, so Priya's default block is now using `admin`. It should use a workspace login, so she switches back:

```sh
ant profile activate default
```

If she has no profile called `default`, she creates one by signing in instead:

```sh
ant auth login --profile default
```

Her organization resources use a separate aliased block that names the admin profile.